The `rate_limits` member of `client.organization` is how the Anthropic Python SDK exposes the organization endpoints of the Rate Limits API, part of the Claude Admin API. Each SDK spells the same path in its own style:

- Python: `client.organization.rate_limits`
- TypeScript: `client.organization.rateLimits`
- C# and Go: `client.Organization.RateLimits`
- Java: `client.organization().rateLimits()`
- PHP: `$client->organization->rateLimits`
- Rust: `client.organization().rate_limits()`